Haiku 5.5 became a choice in the `/model` picker of Claude Code, Anthropic's agentic coding tool for the terminal, with version 2.1.339. The addition covered three cloud providers: Bedrock, Vertex and Foundry. Someone who runs Claude Code through one of those providers types `/model` in a session and finds Haiku 5.5 among the listed models from that release on.